**Assign access** on a Claude Tag connector's page lists the Slack workspaces and channels where Claude can use the connector, and it normally lets an admin add or remove a credential at each place. One exception involves bundles, which hold access such as connectors and apply it in chosen places. When a bundle holds the connector's credential along with other access, such as other connectors, **Assign access** can't add that credential to a place or take it off one.